Claude Managed Agents (beta) gets a first autonomous agent going in four steps:

1. Create an agent.
2. Set up an environment, the configuration for where sessions run.
3. Start a session, a running instance of the agent.
4. Stream the agent's responses.

As an alternative to doing this by hand, Claude Code can set up the agent for you when given this command:

```text
/claude-api managed-agents-onboard
```